**Video SDK for Web reference in the Zoom plugin**

The Zoom plugin is a partner-built Claude plugin kept in the GitHub repository anthropics/knowledge-work-plugins. Among its reference files is one covering the Zoom Video SDK for Web. That reference presents the SDK as a way to build fully customized video applications that run in the browser on Zoom's infrastructure. In its description, the developer controls the user interface, the branding and the user experience.